**Briefing: the Industry Overview, pages 26-31**

*Subject.* This briefing covers the industry pages of the report template used by the initiating-coverage skill, part of the equity-research plugin in Anthropic's anthropics/financial-services repository on GitHub. The template lays out the structure of an equity research initiation report.

*Placement.* Pages 26-31 are assigned to the Industry Overview. Its four parts, in order, are Industry Definition & Market Size, Competitive Landscape, Total Addressable Market, and Industry Dynamics.

*Defining the industry.* The first part asks for 2-3 paragraphs that cover the industry's definition and scope, its current market size, its historical growth rates, and its key trends and drivers. A market size chart goes with the text and shows growth from the historical period through the projected one.

*Competitors.* Competitive Landscape has three elements. One is a 2x2 positioning matrix that places the company against its competitors on key dimensions. Another is a table setting the company beside four competitors, labeled Comp A to Comp D, on revenue, growth %, market share, gross margin and key differentiator. The last is a narrative of 2-3 paragraphs on competitive strengths and weaknesses, market positioning, share gains or losses, and competitive moats.

*Industry forces.* Industry Dynamics applies Porter's Five Forces, a framework for analyzing competition in an industry. Each force receives a rating of High, Medium or Low, together with an explanation. The five are the threat of new entrants, the bargaining power of suppliers, the bargaining power of buyers, the threat of substitutes, and industry rivalry. A numbered list of three key industry trends ends the part, and every trend carries a description and its impact.